**I usually assume cloud versions of an API get new features late. Is it true that the Anthropic managed Claude offering on Google Cloud gets betas at the same time as Anthropic's own platform?**

Yes. Anthropic says that Claude Models on Google Cloud (Anthropic managed) gives Google Cloud customers the full set of Claude API features, and that new features and betas ship on it the same day they go live on the native Claude Platform. The same-day timing covers beta features as well as generally available ones. The statement comes from the October 22, 2026 general availability announcement and concerns the Anthropic managed offering, which Anthropic operates. The Google managed offering is a separate path to Claude on Google Cloud.